A teacher writing a Ruby classroom demo wants to pause after each exchange so students can read what Claude said before anything else happens. She also drafted code to save each reply back into the conversation by hand.

The Ruby SDK tool runner (beta), which runs tools and manages the conversation for Claude, offers `next_message` for this. Each call advances the loop by one turn. When it returns, the assistant message and tool result for that turn are already appended to `runner.params[:messages]`, so her saving code can go. `GetWeather` is her tool class:

```ruby
runner = client.beta.messages.tool_runner(
  model: Anthropic::Model::CLAUDE_OPUS_5_6,
  max_tokens: 1024,
  max_iterations: 10,
  tools: [GetWeather.new],
  messages: [{role: "user", content: "What's the weather in Lisbon?"}]
)

message = runner.next_message
puts message.content
```

Between steps she can add a student's question with `feed_messages`, or finish the remaining turns with `runner.run_until_finished`.